**Working on Notion content without leaving the development environment**

Developers who need to manage rows in a Notion database, update existing content, or create a new document can do it while staying in their development environment. They can also retrieve pages and databases there and run a search that covers the whole Notion workspace. These abilities come from the Notion plugin for Claude Code, listed in the Claude marketplace.